A site reliability engineer at a publisher left the desktop app's event export at errors only. She still finds an unfamiliar entry in her collector about a package installing, and it clutters her error dashboard.

In Claude Desktop on 3P (third-party deployments), `otlpDesktopLogLevel` sets the lowest level of the application's own events to export. Every level except `off`, meaning `error` (the default), `warn`, `info` and `debug`, also sends the event `lam_vm_edr_extension_install_completed`. It goes out each time the workspace VM reports that an endpoint security (EDR) package installed.

Moving between those four levels therefore does not remove the event. The way to leave it out is to filter on the name `lam_vm_edr_extension_install_completed`. Setting the key to `off` would stop it too, but at `off` the app's own events are not exported and users cannot rate Claude's responses.